**`skipDangerousModePermissionPrompt` and `pluginTrustMessage` in the Code tab**

`skipDangerousModePermissionPrompt` doesn't remove the confirmation for Bypass permissions mode in a local session of Claude Desktop's Code tab, because the Code tab has its own confirmation and this key doesn't skip it. `pluginTrustMessage` is likewise not shown there: the warning that users see when they install a plugin doesn't include the message you set. Both Claude Code settings still apply in the terminal, so they can be left in place.